On Monday a meal-kit company updated its support agent with `terraform apply`. The website chat picked up the new behavior, but the in-store kiosks did not. Both start Claude Managed Agents sessions against the same agent, which the team manages with the Anthropic Terraform provider as an `anthropic_beta_agent` resource, a type that calls a beta API.

The place to look is how each client names the agent. Every change applied to an agent publishes a new version. A session that supplies only the agent's ID gets the latest version, which is what the website does. The kiosks send a version alongside the ID, and such a session remains on the version it named.

To have kiosk sessions use the newest version, the developer names the ID alone. To hold them on a chosen version, he keeps naming one and updates that value deliberately.